**Q: Before I put three hours into Claude Academy's course for scientists, what will I actually be able to do afterward?**

AI Fluency for Scientists (beta) sets out three abilities that you should have by the end of the course:

- Get help analyzing sensitive data without sharing the data itself.
- Ask for answers that you can check, with the code, assumptions and sources shown.
- Hand off a whole workflow, and test whether you can trust the result.

The course is aimed at working life scientists (bench, computational or clinical) and needs no prior AI experience. It teaches these skills across 40 lessons, most of which are hands-on exercises in Claude.